**Our product has an API, so we get bug complaints, integration questions and requests for training all mixed together. Any example labels I could hand to Claude for sorting them?**

Three example user intent categories, each with subcategories, cover that range:

* **Technical issue:** hardware problem, software bug, compatibility issue and performance problem.
* **Integration and API:** integration assistance, API usage questions and third-party compatibility inquiries.
* **Training and education:** product training requests, documentation inquiries, and webinar or workshop information.

Compatibility shows up twice, as a compatibility issue under technical issue and as a third-party compatibility inquiry under integration and API, so state clearly which tickets belong to each. Claude's ability to route support tickets is directly proportional to how well-defined your categories are. Treat these lists as examples and adjust them to your product.